A graduate student, Jonas, wrote a loop that collects every Claude model for a benchmarking project. To decide when to stop, he keeps requesting pages until one comes back empty, which wastes a call and feels like guesswork.

The Claude API's List Models response (`GET /v1/models`) answers the question directly. Its top-level boolean `has_more` indicates whether more results exist in the requested page direction. Jonas can continue while it is `true` and stop when it is `false`.

The direction is part of the meaning. When he pages forward by sending the previous response's `last_id` as `after_id`, `has_more` refers to results further forward. When he pages backward by sending `first_id` as `before_id`, it refers to results further back. It doesn't report on both directions at once.